A parameter called `order id` or `items[0]` has to be renamed before an MCP tool can be declared as a custom tool in Claude Managed Agents (beta), since spaces and brackets fall outside the allowed set. Letters, digits, underscores, dots, and hyphens are the only options, so `order_id` and `order.id` both work. A 65-character parameter name is one character too long, and an empty one is too short. This 1–64 character rule applies to property names in the tool's `input_schema`.